Reviewing a dependency, a QA lead asks whether its streaming tests hand ready-made events to one function or run the route that a real response travels. For the shared accumulator fixtures in the Anthropic SDK for PHP (anthropics/anthropic-sdk-php), it is the full route. The accumulator is the code that folds stream events into the message that the non-streaming endpoint returns.

Tests take `<case>.txt`, a raw HTTP streaming response captured verbatim, and replay it through a mock transport. They then consume it via the SDK's real streaming entrypoint. Because the capture includes the status line, the headers and the `text/event-stream` body, the whole path is exercised: HTTP, SSE decoding (turning the `event:`/`data:` frames into events), the stream wrapper, response headers, and accumulation.